**Making an exception to a Claude Code deny rule**

Suppose Claude Code should be blocked from reading every file ending in `.env`, at any depth, while files called `sample.env` stay outside the block. List `Read(*.env)` in a settings file's `deny` list and put `Read(!sample.env)` after it. The exception acts only on earlier `path` or `./path` rules, meaning patterns relative to the current directory, from that same source, so swapping the two entries leaves it with no effect. The leading `!` makes the second pattern a gitignore negation, which works in `Read` and `Edit` deny or ask rules.